**`was found without a corresponding ... block` after a `pause_turn` stop**

When this Claude API error follows a response whose `stop_reason` was `pause_turn`, and its message doesn't say that the tool is missing, the cause is an added user message. That message keeps a waiting server tool, one whose `server_tool_use` or `mcp_tool_use` block has no result block, from running. Remove it so that the request ends with the paused response as an `assistant` message.